**Q: I'm on a Windows laptop and want to reset an M5Stack board. My understanding is that the m5-onboard skill isn't limited to Macs. Is that right?**

That's right. The workflow of the m5-onboard skill, part of the cwc-makers plugin in anthropics/claude-plugins-official, runs on macOS, Linux and Windows. Resetting a board is also one of its intended uses. The skill's description says it should be used whenever a user plugs in an M5Stack or ESP32 board, or wants to flash, provision or reset one. The phrase "m5-onboard go" is a trigger as well. On Windows the serial port shows up with a `COMx` name such as `COM3`.